**Where Claude skills work beyond the chat window**

Skills are packages of specialized knowledge and workflows that extend Claude. The ones you enable in your Claude settings are also available in the Microsoft 365 add-ins and in Claude Code.

**Microsoft 365 add-ins.** Claude for Excel, PowerPoint, Word, and Outlook can all use your enabled skills. Describing a task naturally is enough, because Claude recognizes when a skill applies and uses it. To choose one yourself, type / in the sidebar and select from the available skills, such as /debug or /deck-check. A skill built with a specific Excel or PowerPoint template lets Claude for Excel or Claude for PowerPoint load that template exactly into the file that is currently open.

**Adaptation.** Claude fits a skill to the surface, meaning the app it is running in. A research skill may produce a Word document in Cowork and detailed data breakdowns in Excel. Some skills may work better on one surface than on others. When you let Claude work across apps, it can orchestrate another app to apply the skill.

**Claude Code.** In the terminal, Claude Code v2.1.273 or later loads your enabled skills when you sign in with the same Claude account. These include skills you created or turned on and skills an owner provisioned for your organization. The `/skills` command lists them under "claude.ai sync." Syncing happens when a session starts, followed by a check for changes about every 10 minutes. It runs one way, reading from your Claude account and never changing anything there. No sync occurs when Claude Code is signed in with an API key or runs on a cloud provider such as Amazon Bedrock. Setting `syncClaudeAiSkills` to `false` in your Claude Code settings stops it.